A solo founder starts long tasks in Claude Code and then leaves for customer calls. She often returns to a stalled session. Sometimes Claude asked a question that nobody answered, and sometimes she reached her claude.ai usage limit and the work stopped there.

Claude Code has a setting for each case. `askUserQuestionTimeout` lets an unanswered question auto-continue after idle time. `autoContinueAtUsageLimit` waits in the open session and continues the task automatically after a claude.ai usage limit resets, so she should leave the session open.

Both keys have the scope `User or managed`. She adds them to her user file, `~/.claude/settings.json`, and an organization could deploy them in managed settings. Neither key goes in a project's `.claude/settings.json` or `.claude/settings.local.json`.